Existing code that calls an MCP SDK's authorization callback should still compile once the SDK gains issuer validation. To achieve that, SDK authors extend the callback signature in an additive way, for instance by making `iss` (the authorization server's issuer identifier) an optional argument. The expectation comes from SEP-2468, the Model Context Protocol proposal created 2026-03-25. Compiling does not guarantee a working flow, since a host that omits `iss` is rejected when its authorization server advertises `authorization_response_iss_parameter_supported: true`.